Tasks is the foundation that the Model Context Protocol (MCP) already has for durable asynchronous execution. It is provided as an extension with the identifier `io.modelcontextprotocol/tasks`, and its specification is SEP-2663: Tasks Extension. The MCP Tasks and Events Working Group continues its development, and that group's scope includes stabilizing the extension and promoting it into the core MCP protocol.